Marta maintains a small JavaScript MCP server for a math-tutoring project. She wants one of its tools to show a clickable display in Claude, and she has been searching `@modelcontextprotocol/sdk` for functions that attach one.

The display is an MCP App, and its server helpers come from a separate package, the MCP Apps SDK. She installs the 1.x line, which pairs with the 1.x MCP SDK, by running `npm install @modelcontextprotocol/ext-apps@^1`. Then she adds one import below her existing SDK imports:

```js
import { McpServer } from '@modelcontextprotocol/sdk/server/mcp.js';
import { StreamableHTTPServerTransport } from '@modelcontextprotocol/sdk/server/streamableHttp.js';
import { createMcpExpressApp } from '@modelcontextprotocol/sdk/server/express.js';
import { registerAppTool, registerAppResource, RESOURCE_MIME_TYPE } from '@modelcontextprotocol/ext-apps/server';
```

`registerAppTool` and `registerAppResource` wrap the MCP SDK's own `registerTool` and `registerResource` and fill in the UI metadata. `RESOURCE_MIME_TYPE` is the MIME type that an MCP App resource must have, `text/html;profile=mcp-app`.